On an operations team, Sofia looks after a server that streams diagnostic messages to its client over the protocol connection, with a verbosity setting that the client can change. She needs to know which definitions in that path are being retired.

This is Logging in the Model Context Protocol (MCP). SEP-2577, created 2026-04-14 and Final, deprecates six Logging types:

- `LoggingLevel`: the syslog severity level enum
- `SetLevelRequestParams`: parameters for `logging/setLevel`
- `SetLevelRequest`: the client-to-server request to set the level
- `SetLevelResultResponse`: the JSON-RPC response wrapper
- `LoggingMessageNotificationParams`: parameters for the log message notification
- `LoggingMessageNotification`: the server-to-client log message

None is removed during the deprecation period, so her diagnostics still flow. The proposal names stderr for stdio transports and OpenTelemetry for structured observability as better-suited mechanisms. Sofia confirms details in the current specification, since the SEP is a historical record.